On a Friday evening, a two-person design studio pushes an update to its plugin, which is listed in the Claude directory. The developer portal shows that the new version didn't pass. One partner worries that the plugin has vanished from the directory for the weekend and suggests posting an apology to users.

No apology is needed, because the listing stays up. Each new commit on the branch or tag that the directory tracks goes through the same validation and security scan as the first submission. A version that doesn't pass doesn't take the listing down, and neither does a version that is held for a reviewer. In both cases the directory keeps serving the last published version until a newer one is published.

The partners can fix the problem on Monday and push again to the tracked branch or tag.